**One company, one tool call**

A question about a single company does not need every document index, and the user does not have to name a tool. When the Claude Cookbook's LlamaIndex notebook of March 2, 2024 asked "What was Lyft's revenue growth in 2021?", its Python agent, set up with Claude Opus 5.5 (`claude-opus-5-5`), made the choice itself. It had two QueryEngine tools, each a retrieval engine over one 10-K filing. One observation, reporting growth of $843.6 million or 36%, was enough for it to answer. The `ReActAgent` had called only `lyft_10k`, once, leaving `uber_10k` unused.